**Q: I don't have an Admin API key, so I figure /claude-api cost-optimize won't work for me. Correct?**

No, the key is only one of three ways it can profile spend. The /claude-api cost-optimize command in Claude Code runs a holistic cost audit of application code that uses the Claude API, and it starts by finding where your tokens go. With a Claude Admin API key, it draws on your organization's usage and cost reports. If your application logs the usage object on each API response, it can work from that. Failing both, it reads your request-building code and estimates.